Anyone who wants to see a complete plan before running `/html-plan` can look at an example that comes with the plugin. The file sits in the `examples` folder under `skills/html-plan`, and its full path is `skills/html-plan/examples/scheduled-send.html`. The README of html-plan, the community plugin that turns a task description into a plan on one HTML page, names this file as the place to see a full plan.